After acquiring a smaller competitor, a payroll-software maker has two Claude organizations and an internal catalog of capacity notes. An engineer joins the two sets of limits on each row's top-level identifier and gets no matches. Joining on the sorted list of model names works for now, but it seems fragile.

The Rate Limits API offers one stable key: the `id` inside each entry's `group` object, which starts with `rlg_`. A rate limit group has that same `id` in every organization and on every workspace override, and it never changes. It is the value to use for matching entries across organizations or against the catalog.

Both earlier attempts rely on unstable values. The entry's own `id` differs for each organization, which explains the empty join. The `models` list changes when Anthropic moves a model between groups.